**My timeout handler resubmits the plugin when the scan is slow. Good idea?** *With other services I just resend the job on timeout, so my Claude Plugins API script uploads the identical files whenever `content_scan` is still `processing` after 15 minutes.*

Remove that resubmit. While a version's scan is `processing`, do not upload the same files again. Have the handler check the existing version's scan again later instead.

The 15 minutes is a time limit of your own, and hitting it once means you handle the version as blocked for now. If the scan is still `processing` after you have reached that limit several times, contact support. Should a later read show a different result, such as `pass`, `warn` or `errored`, act on that result.